**Following a change of engagement in a Zoom Contact Center web app**

After the engagement context changes, an app with per-engagement state has to track the engagement named in the event and redraw for it. The Zoom Contact Center web example in Claude's partner-built Zoom plugin (anthropics/knowledge-work-plugins) does this in three steps: it updates `currentEngagementId` from the payload, prepares a state entry with the helper `ensureState` provided the ID is not empty, and re-renders. The steps run in the handler that `zoomSdk.addEventListener` attaches to `onEngagementContextChange`:

```javascript
zoomSdk.addEventListener("onEngagementContextChange", (evt) => {
  currentEngagementId = evt?.engagementContext?.engagementId || "";
  if (currentEngagementId) ensureState(currentEngagementId);
  render(currentEngagementId);
});
```